**Why `0x2e7d32` appears as `#337733` in a Claude Code mod**

A mod author who gives a grid cell the green `0x2e7d32` sees `#337733` in the terminal. The shift is expected behavior of the `Raster` element, which Claude Code mods use for heat maps, sparklines, and game boards made of colored character cells. Every color handed to it is rounded to an entry in a smaller palette, so what gets drawn can differ from the requested value.